Fifty thousand tokens is the lowest threshold at which the Claude Messages API can be set to summarize a conversation automatically, so a developer hoping to compact at 30,000 has to pick a higher number. With no number chosen, summarization begins at 150,000. The count is always of input tokens, because `input_tokens` is the sole supported trigger type. These settings live in the `trigger` parameter of the `compact_20260112` edit, part of the threshold compaction beta (header `compact-2026-01-12`). The earliest permitted setting looks like this:

```json
"trigger": {"type": "input_tokens", "value": 50000}
```